`mcpPersistentAlwaysAllowEnabled` affects how long a file approval lasts in Claude Desktop on 3P, version 19.56994.0 or later. A file approval is the user's consent for Claude to send files to, or save files from, a managed MCP server. With the key set to `false`, the approval lasts only for the session. Otherwise it holds until the user disconnects the server, or an administrator removes the server's entry or changes its `url`.